**Is it true that any capped thread makes the whole session report `budget_reached`?**

*That's what I told my team about multiagent sessions in Claude Managed Agents, and our handler stops answering tool calls as soon as one thread pauses for budget.*

No, and the handler should change. When one thread is paused at the budget cap and a different thread is waiting on a tool ask (a call that needs your result or your approval), the session-level `stop_reason` is `requires_action`. Answer the ask the way you normally would, for example with `user.custom_tool_result` or `user.tool_confirmation`. Settling it doesn't trigger a model request. It also doesn't release the thread that the budget paused; that needs a budget update, either to a value above the consumed list cost or to `"budget": null`.